A phrase such as "hey claude" at the start of a message can be treated as a mention by the Telegram plugin for Claude Code. The regex `^hey claude\\b`, written as it appears in JSON, describes that phrase, and because matching ignores case, capitalization makes no difference. Several regexes can be listed together, and they can be set from a Claude Code session:

```
/telegram:access set mentionPatterns '["^hey claude\\b", "\\bassistant\\b"]'
```

They are stored in `access.json` as the array called `mentionPatterns`.